Greenhouse operators get a morning briefing from a Python script, and the first step must fetch live outdoor conditions rather than accept a general reply. The developer wants one specific function called on every run.

With the Claude API, `tool_choice` of type `tool` plus the tool's `name` forces that exact call. It needs a model that accepts forced tool use, such as Claude Opus 5; Claude Opus 5.6, among others, returns a 400 error. Manual extended thinking must be off, since it causes an error too. The response opens with the `tool_use` block that carries the call.

```python
import anthropic

client = anthropic.Anthropic()
tools = [{
    "name": "get_weather",
    "description": "Get the current weather in a given location",
    "input_schema": {
        "type": "object",
        "properties": {"location": {"type": "string"}},
        "required": ["location"],
    },
}]

response = client.messages.create(
    model="claude-opus-5",
    max_tokens=1024,
    tools=tools,
    tool_choice={"type": "tool", "name": "get_weather"},
    messages=[{"role": "user", "content": "Conditions in Salinas, CA?"}],
)
```